`require-tests-run` is an example rule in the README of Anthropic's hookify plugin. It blocks Claude from stopping if no test commands appear in the session transcript. The example is written with `enabled: false`, and the README says to enable it only when strict enforcement is wanted.

```markdown
---
name: require-tests-run
enabled: false
event: stop
action: block
conditions:
  - field: transcript
    operator: not_contains
    pattern: npm test|pytest|cargo test
---

**Tests not detected in transcript!**

Before stopping, please run tests to verify your changes work correctly.
```